For a game studio's build assistant, the lead wants file reads and edits to proceed with little interruption, every shell command to be seen by a person first, and no web searching or page fetching. The developer assumes this takes several agents.

One agent in Claude Managed Agents can mix permission policies. Inside its `tools` array, `default_config` applies to all tools of the built-in toolset, and `configs` holds per-tool overrides:

```json
{
  "type": "agent_toolset_20260401",
  "default_config": { "permission_policy": { "type": "auto" } },
  "configs": [
    { "name": "bash", "permission_policy": { "type": "always_ask" } },
    { "name": "web_fetch", "enabled": false },
    { "name": "web_search", "enabled": false }
  ]
}
```

Here `auto` is the default, so the server evaluates each call and runs it, denies it or pauses it. The `bash` entry requires approval through a `user.tool_confirmation` event, and both web tools are switched off.